**Q: I'd like to lead a working group in the Model Context Protocol project. Do I have to become a Maintainer first?**

No. In the Model Context Protocol (MCP) project, the WG Lead role (the lead of a working group) requires Member status, not Maintainer status. The same holds for the IG Facilitator role, which is its counterpart in an interest group. A Member is an established, active contributor, one step below Maintainer on the contributor ladder.

The order can even run the other way from what you assumed: the work you do as a WG Lead or IG Facilitator counts toward advancement to Maintainer. Both roles also have their own requirements, sponsorship and duties, so Member status is the rank you need rather than the only condition.